**Do I really have to restart our servers after stripping an MCP server from an agent? Seems heavy.**

Yes. With workload authorization grants (beta) in self-hosted Claude Managed Agents, a held token works again if the MCP entry comes back before every server has restarted. After you remove the entries and toolsets, finish in this order:

1. Have the authorization server refuse the agent and its subagents, and revoke their tokens.
2. Restart all of your self-hosted servers.
3. Revoke any other vault credential for that MCP server where it was issued.

These steps stop the agent, not the person who wrote it. Its author can still use other allowed agents.